Hana uploaded her team's contract-review instructions in organization settings this morning, saw no error, and told the legal operations channel to try them. Claude showed no sign of knowing the new process, and she wondered whether the upload had silently failed.

Nothing failed. When an admin uploads a plugin archive for Claude Tag, the plugin (a package of one or more skills) goes into the organization's catalog but isn't attached anywhere. Until an admin attaches it, no channel has it.

Hana has one more step. She can open a bundle's page, select **Add**, then **Plugin**, and pick the upload, so that it applies wherever that bundle applies. She can instead add it for all of Slack from the **Skills and plugins** tab under **Claude's access**.